Priya has been attending meetings of a Model Context Protocol (MCP) Working Group and would like to run such a group herself. She also wants to know whether those meetings count for anything in the wider project.

Two companion documents cover her questions. SEP-2148, "MCP Contributor Ladder", created on 2026-01-15, defines the project's roles and advancement criteria. SEP-2149, "MCP Group Governance and Charter Template", defines how Working Groups and Interest Groups operate.

They intersect in two ways. Leading a Working Group or an Interest Group requires Member status on the ladder, where a Member is an established, active contributor. In the other direction, group participation is a recognized pathway to ladder advancement. Priya's meeting work can therefore help her toward Member status, which she needs before leading. SEP-2148 is Final and records the design as accepted, without later changes.